Method 3, "Client-Side Tracking", is one of the ways the "Minutes Calculation for Billing" guide measures Zoom Video SDK usage. The guide belongs to the partner-built Zoom plugin in the GitHub repository anthropics/knowledge-work-plugins. Under this method, usage is tracked locally inside the SDK application itself. The guide supplies two sample classes, both named `UsageTracker`, one for React Native/JavaScript and one for Windows/C++:

```javascript
// React Native / JavaScript SDK tracking
class UsageTracker {
```

```cpp
// Windows/C++ SDK tracking
class UsageTracker : public IZoomVideoSDKDelegate {
```